In a tool-using exchange, the Messages API of Claude Platform handles one step at a time: you send a conversation, and the API returns Claude's next message. If that message is a tool call, the answer is not finished yet, and a second request is needed to get it. Your own code assembles that follow-up request using the content of the first response. This request-and-response cycle around a tool call is known as a tool loop.